**Can Arm machines run the 3.0.0 tunnel images?**

A team whose Linux machines are 64-bit Arm may wonder whether the Claude Enterprise MCP tunnel stack has images for them. Release 3.0.0, dated December 15, 2026, did cover that platform. Its proxy image `tunnel-gateway` and its tunnel client image `tunnel-client` were both published for `linux/arm64`, and for `linux/amd64` as well. No other platform was listed for that release.